A bank password is never requested or seen by Claude when a user links an account, because the user does the bank sign-in personally through Plaid. Plaid is a service that connects apps to banks, and it is where the user accepts its terms and approves read-only access for Claude. Until that sign-in happens, no account is connected to Anthropic's Personal Finance in Claude.